After a ferry operator's timetable vendor opened a second API hostname, calls to the new one started failing, and the vendor saw a meaningless string where the key belonged. Calls to the old hostname still worked.

That string is the placeholder of a Claude Managed Agents (beta) `environment_variable` vault credential, which normally becomes the real secret at egress. Two independent settings govern the swap. `allowed_hosts`, inside `networking`, lists the hosts it happens for. `injection_location` picks the request parts, `header` or `body`. A literal placeholder at the third party means one of two things: the destination host isn't covered by `allowed_hosts`, or the placeholder sat in a disabled location, where it is neither substituted nor stripped.

Here the first cause fits, so the developer checks whether the new hostname is covered, then confirms the request part. The environment's networking must allow that domain too.